A backend developer at a news publisher is sorting Claude API spending by model and by batch versus standard traffic. Her database rejects some rows because the model column is empty, and she suspects corrupt data.

The empty values are expected from the legacy cost report endpoint, `GET /v1/organizations/cost_report`. Five result fields are `null` when the request doesn't group by `description`, and also for non-token costs:

- `context_window`: `"0-200k"` or `"200k-1M"`
- `service_tier`: `"batch"` or `"standard"`
- `speed`: `"standard"` or `"fast"`
- `token_type`: the type of token
- `model`: the model name used, such as `claude-opus-5-5`

`model` has one more exception: it is `null` for token costs with no model ID. She should send `group_by[]=description` and allow nulls in all five columns, since rows such as web search costs leave them empty. New integrations should use `GET /v1/organizations/analytics/cost`.